A signed WebSocket connection is the link that carries Claude Enterprise inference requests to an organization's security server for inspection. The routing applies to every inference request, on the condition that the organization has switched the feature on. Anthropic introduced this mechanism on August 5, 2026, as part of its beta inline data loss prevention feature for Claude Enterprise, inference hooks.